# Troubleshooting: missing or unexpected data in Claude Agent SDK telemetry

These entries apply to OpenTelemetry exports from the Claude Agent SDK in Python and TypeScript. Tracing is in beta and needs `OTEL_TRACES_EXPORTER` plus `CLAUDE_CODE_ENHANCED_TELEMETRY_BETA=1`.

**Spans show timings and names but no content.** This is the default. Durations, model names, and tool names are on every span, while the material the agent reads and writes is recorded only after you opt in. Set the content variables below only if your observability pipeline is approved to store the data your agent handles.

**A span has no token counts.** Check whether the API request succeeded. Token counts are written when the underlying request returns usage data, so a failed or aborted request may leave them off its span.

**The prompt is absent from `claude_code.interaction`.** Prompt text reaches that span, and `claude_code.user_prompt` events, when `OTEL_LOG_USER_PROMPTS=1` is set.

**No `tool.output` event appears on `claude_code.tool`.** Two conditions must hold: `OTEL_LOG_TOOL_CONTENT=1` is set and tracing is enabled. The span event can contain file contents, Bash output, and results from MCP tools, WebFetch, and WebSearch.

**Tool output stops partway.** The default limit is 60 KB per attribute. Configure it with `CLAUDE_CODE_OTEL_CONTENT_MAX_LENGTH`.

**Span attributes still lack tool content.** `OTEL_LOG_TOOL_CONTENT` controls the span event. Span attributes carry tool content under separate gates.

**Third-party plugin or skill names are visible.** To hide them in `plugin.name` and `skill.name`, set `OTEL_LOG_TOOL_DETAILS=0` explicitly.